**A reviewer hadn't yet approved one tool call, but the agent went on doing other things. Is that a bug?**

That's the expected behavior with async tools in Claude Managed Agents (beta). The feature lets the agent keep working while tool calls are open, and this includes calls that are waiting on you, such as one pending a `user.tool_confirmation`. An approval holds back one call, the one it's attached to. The agent's other work isn't stopped while your reviewer decides.

This deserves a close look if you depend on an approval to prevent an action from happening. Before enabling async tools for such an agent, account for the fact that the approval gates only that single call and doesn't freeze the session.